**Q: While reviewing a coworker's Claude Messages API code, I saw `cache_control` next to `model`. My own code puts it inside a content block. Is one of us wrong?**

Neither placement is a mistake. They are the two ways to enable prompt caching, which reuses an already-processed prompt prefix. Your coworker is using automatic caching: one `cache_control` field at the top level of the request, with the system placing the cache breakpoint on the last cacheable block and advancing it as the conversation lengthens. That is the best fit for multi-turn chats whose history keeps growing. Your version sets an explicit cache breakpoint, meaning `cache_control` sits directly on an individual content block. Keep that style when you want fine-grained control over exactly what gets cached.